**Q: I came across something called B12 Website Generator while browsing Claude plugins. What does it actually do?**

B12 Website Generator is a plugin in the Claude marketplace, listed at claude.com/marketplace/plugins/b12-website-generator and powered by B12. It uses AI to build a website: it generates the site, designs it, writes the code and writes the copy, meaning the text that appears on the pages. B12's listing says the result is a professional, engaging and user-friendly website created in seconds. That description of speed and quality is B12's own claim. The listing gives hello@b12.io as the contact address.